**My handler for Claude's text editor tool works on the happy path. What should I tighten so it never changes something nobody intended?**

Three things. Validate all inputs before acting on them. Make sure each `str_replace` replacement matches exactly one location in the file, meaning the `old_str` text appears once. Handle errors gracefully by reporting them to Claude in a `tool_result` on the Messages API:

```json
{
  "type": "tool_result",
  "tool_use_id": "toolu_01A09q90qw90lq917835lq9",
  "content": "Error: Found 3 matches for replacement text. Please provide more context to make a unique match.",
  "is_error": true
}
```

Zero matches gets the same shape with "Error: No match found for replacement. Please check your text and try again." This applies to `text_editor_20250728`, the tool type for Claude 4 and later models.